**Design note: storing container IDs for the Claude code execution tool**

*Goal.* Our service keeps a user's working files between Claude API requests. It saves the container ID from one response and sends it in the `container` parameter of the next. With the Python SDK:

```python
response2 = client.messages.create(
    container=response1.container.id,
    model="claude-opus-5-6",
    max_tokens=4096,
    messages=[
        {
            "role": "user",
            "content": "Read the number from '/tmp/number.txt' and calculate its square",
        }
    ],
    tools=[{"type": "code_execution_20250825", "name": "code_execution"}],
)
```

Here `response1` is an earlier response that created the file. This tool version preserves files. Keeping Python interpreter state as well takes `code_execution_20260120` or later plus programmatic tool calling, which Claude Haiku 4.5 doesn't offer.

*Lifetime.* A container lasts 30 days counted from its creation. About 5 minutes of inactivity triggers a checkpoint, and a request with the ID inside the 30-day window restores the container.

*What we track.* We record when we first received each ID and estimate the deadline from that. We don't read the deadline from `expires_at` in the response's `container` object, because that rolling timestamp is shorter and doesn't report the 30-day limit.

*Fallback.* Referencing an expired container yields an error rather than a restore. The handler resends the request with `container` omitted, then stores the new ID.

*Scope.* Containers belong to the request's workspace, as with the Files API, so we store the workspace with each ID. Each container is fully isolated from other containers and the host, with file access confined to the workspace directory.